**Q: My old script reads `private` on a Linear team to see who can view it. That's still the right field, isn't it?**

It isn't. In the Linear GraphQL API, `private` on a team is deprecated, and `visibility` is the field to use. The linear-api skill reference in Anthropic's claude-tag-plugins repository lists these team settings:

```graphql
{ team(id: "ENG") {
    id key name description icon color visibility
    cyclesEnabled defaultIssueState { id } triageEnabled
} }
```

Two other kinds of team data sit on the same object. Team membership is read through `members` and `memberships`, and the labels scoped to that one team are read through `labels`. All three are list fields that return their items under `nodes`.